**Q: Can I keep going in an old chat after importing my Claude Desktop zip, or are imported ones read-only?**

You can continue them. In Claude Desktop connected to Claude for Government, chats imported from a zip export appear in the sidebar on the new computer. Open one and send your message.

Expect one extra step: the first time you send a message in an imported chat, Claude asks you to confirm. Select **Trust and resume** and the conversation carries on. The confirmation is per chat, so if you pick up three imported conversations, you'll see the prompt the first time in each of the three.